**Briefing: the Carta CRM plugin**

Carta CRM is a plugin listed in the Claude marketplace on claude.com, at https://claude.com/marketplace/plugins/carta-crm. CRM stands for customer relationship management, and the plugin shares its name with the system it works on, the Carta CRM. According to its listing, the plugin lets users manage that system conversationally, meaning through requests made in conversation.

**How it connects.** The plugin works through the Carta CRM MCP Server. MCP is the Model Context Protocol, and this server is the route that the listing names between the conversation and the Carta CRM.

**What it can do.** The listing names four actions:

1. Search
2. Add
3. Update
4. Enrich

**What it works on.** Six kinds of records in the Carta CRM are named:

1. Investors
2. Companies
3. Contacts
4. Deals
5. Notes
6. Fundraisings

Taken together, these lists show that the plugin goes beyond lookup. Searching finds records that are already in the Carta CRM, while adding, updating and enriching put new records in or change existing ones.

The listing's own description reads: "Manage the Carta CRM conversationally — search, add, update, and enrich investors, companies, contacts, deals, notes, and fundraisings via the Carta CRM MCP Server."